**Work in flight can carry cost past the limit**

Work that is already open can keep going after a Claude Managed Agents (beta) session with async tools reaches its cap, and the list cost can end up above the amount that was set. The server compares spending with the limit ahead of every model request and at the moment one of the agent's scripts makes a tool call. That limit is the session budget, which is optional and can't be added once the session exists.